**Q: Admin here. Is there an org-wide switch for skills that Claude Code gets from MCP servers?**

There is: `disableDirectMcpSkills`. This Claude Code setting turns skills from MCP servers on or off for your organization. Its reach has one limit: it applies to skills from MCP servers other than connectors, so skills from connectors fall outside what it controls.

The key has `Managed` scope, which means it can only go in the managed settings your organization deploys. It doesn't belong in a developer's `~/.claude/settings.json`, in a project's `.claude/settings.json`, or in `.claude/settings.local.json`.